The `memory_store` resource type connects a memory store (workspace-scoped persistent memory) to a session in Claude Managed Agents (beta). It is an entry in the session's `resources[]` array, and its `memory_store_id` field names the store:

```
{"type": "memory_store", "memory_store_id": ...}
```

This entry is accepted only at session-create time. A store can't be attached to a session that already exists.